**Finding a command or skill file in the legal plugin**

Five Markdown files define the slash commands of Anthropic's Legal Productivity Plugin: `review-contract.md`, `triage-nda.md`, `vendor-check.md`, `brief.md` and `respond.md`, all kept in `commands/`. Skills live in `skills/`, where each has its own `SKILL.md`, as in `nda-triage/SKILL.md`. Alongside those two directories are `.claude-plugin/plugin.json`, `.mcp.json` and `README.md`. Per the layout given in the plugin's README, everything listed here belongs to the folder named `legal/`.